**Q: My plan for cutting Claude API spend is to pick a model at default effort, then tune effort. Or should I brute-force every combination?**

Both plans have a flaw. Fixing the model at default effort and tuning afterwards cannot see the configuration that is frequently cheapest, a stronger model at lower effort. A full factorial grid does find it, but only by paying for every cell, and most of those cells are in the expensive corner. Treat model × effort as one surface and search it with a staircase walk: put model tier on one axis and effort on the other, then step along the boundary between cells that meet your quality floor and cells that don't.